Outbound dependencies, in Check 6 (Scope boundary) of the code-modernization plugin's modernize-preflight command, are things inside `legacy/$system`, the legacy code folder, that depend on source code outside it. Examples are project or module references, shared includes and a parent build file. The command lists each one, because the map and the delta catalog see only what lies under `legacy/$system` and would silently miss them.